**A clean log, yet dropped thinking blocks**

An app's internal message log can show an unchanged history while the Claude API still drops `thinking` blocks on a preserved-thinking model such as Claude Sonnet 5.5. A lossy round trip through the app's own message types alters what is sent, and a dump of those same objects hides the re-serialization. The API judges the conversation as it was transmitted, so the recording should come from the same level when that is feasible. Capture at the HTTP layer, through an SDK hook, a logging transport or a proxy.